On Docker Compose, a Files API bucket needs a dedicated credential. When a self-hosted Claude Managed Agents server keeps file contents in a bucket, the operator passes that credential to the server and doesn't use the cloud role of the host. The reason is exposure: the host's role could be taken by code in a session, which would then reach every file. The Files API is in preview on self-hosted servers, and its store can be a bucket or, for servers on one host, a directory.